# Design Note: MCP's Deprecation Policy Compared with Kubernetes

SEP-2596, the Model Context Protocol's feature lifecycle and deprecation policy (a Final Process SEP created 2026-04-17), refers to Kubernetes practice at two points where it chose a narrower design.

## One floor instead of maturity tiers

Kubernetes sorts features into alpha, beta and GA, and less mature features get shorter deprecation windows. MCP's policy has no such tiers: any feature in the Active state must spend at least twelve months Deprecated before removal, apart from the expedited path for security risks. The cost of uniformity is visible in MCP's own history. JSON-RPC batching arrived in revision `2025-03-26` and was removed in `2025-06-18`. Kubernetes-style tiers would have permitted that reversal without a year-long deprecation. SEP-2596 did not introduce them, and left to a follow-up SEP the question of an Experimental tier whose window would be shorter or zero.

## A warning in SDKs instead of in responses

Kubernetes has a `Warning` header. SEP-2596 places the deprecation warning in MCP's official SDKs through its obligations on Tier 1 SDKs (a tier from SEP-1730, the SDK tiering system). Anyone who implements MCP without an official SDK and also skips the changelog therefore gets no notice ahead of a removal.

A signal carried in the protocol itself would close that gap, and SEP-2596 names a `_meta` deprecation field on responses as one possible form. The field is an illustration, not something SEP-2596 specifies. Changing what travels on the wire needs a Standards Track proposal, so it lay beyond this Process SEP.